**iTerm2: mouse wheel is dead in Claude Code fullscreen, but PgUp/PgDn work fine. Fix?**

Turn on mouse reporting. Claude Code's fullscreen rendering, a research preview, scrolls inside the app, so the wheel only works when the terminal forwards mouse events to Claude Code. Most terminals forward them whenever an application asks, but iTerm2 controls this per profile.

Go to Settings → Profiles → Terminal in iTerm2 and switch on Enable mouse reporting for the profile you use. That setting matters beyond the wheel: click-to-expand, which opens collapsed tool results, and text selection both depend on it as well.